Before building a geography quiz backend in Rust, a developer wants the smallest program that asks Claude one question and prints the answer, without assembling HTTP requests by hand.

The Claude API Rust SDK (the `anthropic` crate, in beta and async only) does this with a client, a params value and one awaited call:

```rust
use anthropic::Client;
use anthropic::types::messages::{MessageCreateParams, MessageParam};

#[tokio::main]
async fn main() -> anthropic::Result<()> {
    let client = Client::from_env()?;

    let params = MessageCreateParams::new(
        "claude-opus-5-6",
        [MessageParam::user("What is the capital of France?")],
        16000, // max_tokens
    );
    let message = client.messages().create(&params).await?;
    println!("{}", message.text());
    Ok(())
}
```

`MessageCreateParams::new` takes three arguments in order: the model, the messages and `max_tokens`. `client.messages().create(&params)` sends the request, and `message.text()` gives the reply's text. Because `main` returns `anthropic::Result<()>`, the `?` operator passes errors up.